The founder of a thriller-writing app is building a cost spreadsheet. Some scenes start on Claude Fable 5.2, get declined partway through and are finished by Claude Opus 4.8, and she needs to know how to price them.

That handoff is the Claude API's beta server-side refusal fallback, set with `fallbacks=[{"model": "claude-opus-4-8"}]` and the `server-side-fallback-2026-07-01` beta on a `claude-fable-5-2` request. A mid-stream decline, where the first model stops after producing some output, is billed at normal rates. The rescue, meaning the re-run on the fallback model, is billed at that fallback model's own rates. Cache repricing is applied automatically.

Such a scene thus has two parts in her spreadsheet: the declined Fable 5.2 attempt and the Opus 4.8 rescue. This mid-stream rule covers declines after output begins; a decline before any output is a separate billing case.